An engineering manager at a game studio notices that asking a coding tool to fix a bug uses far more tokens than asking a question in a chat window, and he wonders whether something is misconfigured. Anthropic's article on Claude Code costs on Google Cloud, dated October 27, 2026, explains the gap. Chat is a Q&A conversation. Claude Code is an agentic tool, and according to the article it spends more tokens per task relative to chat because it does multistep work: reading files, running tools and reasoning across a whole task. Since Claude on Google Cloud has consumption-based pricing, those additional tokens appear on the bill. The manager should therefore expect a task delegated to Claude Code to consume more tokens than a chat exchange.